**I've been sending `claude-haiku-4-5` to the Claude API because it's shorter, and it works fine. I assumed it's locked to one version like any other ID. Am I wrong?**

Yes, that string is an alias. On the Claude API, the Claude 4.5 models have these shorter names, and each one points to the most recent dated snapshot for its minor version. A dated snapshot is an ID that ends in a date, such as `claude-haiku-4-5-20251001`.

Anthropic guarantees that the model behind a model ID stays constant for that ID's lifetime, but aliases are excluded from the guarantee. To pin Claude Haiku 4.5, send the dated ID. Similar-looking names from the 4.6 generation onward, like `claude-sonnet-4-6`, are a different case: they are real model IDs and are pinned.